**Big skill folder on an MCP server. How do I get the rest of the listing?**

Page through it the way you would with `resources/list`. SEP-2640, the MCP Skills Extension (Final, created 2026-04-23), gives `resources/directory/read` the same pagination contract. The request carries the directory's `uri` and an optional `cursor`. Whenever a result includes `nextCursor`, send that value back as `cursor` to retrieve the next page:

```json
{
  "jsonrpc": "2.0",
  "id": 8,
  "method": "resources/directory/read",
  "params": {
    "uri": "skill://pdf-processing/templates",
    "cursor": "<nextCursor value from the previous result>"
  }
}
```

Paging continues through the direct children of that one directory. It does not descend into subdirectories, which need their own calls. The server must have declared `directoryRead: true` before you use the method.